The owner of a PHP payroll-questions widget asks a pointed question in code review: if the upgraded library stores named constants differently, will Claude receive different requests, or will the code that parses replies break?

Neither happens. In v1 of the Claude API PHP SDK (API version `2026-10-21`), an enum case passed to `with()` or to a setter like `withAllowedCallers()` is stored as its value instead of as the case. The JSON that the SDK sends to the Claude API is the same as before, and objects that the SDK builds from a response don't change.

The review can be narrowed to one pattern: setting a property with a case, reading it back, and comparing it with that case. Such a comparison now comes out false with no exception. Compare with the value instead:

```php
$tool = CodeExecutionTool20250825::with(allowedCallers: [AllowedCaller::DIRECT]);
in_array(AllowedCaller::DIRECT->value, $tool->allowedCallers, true);
```